**Which streamed events feed a per-request record of tokens and finish status?** *My table for Claude Messages API calls has input tokens, output tokens and why the reply ended. I hoped one event had all three.*

In a basic stream, you fill that row from two events. The opening `message_start` holds initial usage such as `{"input_tokens": 25, "output_tokens": 1}`, while its `content` is empty and its `stop_reason` is null. The stop reason and later usage come in `message_delta`:

```sse
event: message_delta
data: {"type": "message_delta", "delta": {"stop_reason": "end_turn", "stop_sequence":null}, "usage": {"output_tokens": 15}}
```

For this example, the row reads 25 input tokens, 15 output tokens and `"end_turn"`. A stream has one or more `message_delta` events, and their `usage` counts are cumulative, so keep the latest value and don't add them together.